Which revision of the instructions produced last Tuesday's output? A team making pattern-grading software for clothing designers tracks that in a spreadsheet, and its Java developer wants the code itself to state the revision a run uses. Agents in Claude Managed Agents are versioned: an update that changes an agent creates a new version, and each version is immutable. A session can name both the agent's ID and its version through the typed `BetaManagedAgentsAgentParams`, a beta class in `com.anthropic.models.beta.sessions`:

```java
var session = client.beta().sessions().create(SessionCreateParams.builder()
    .agent(BetaManagedAgentsAgentParams.builder()
        .id(agent.id())
        .version(agent.version())
        .build())
    .environmentId(environment.id())
    .build());
```

`agent` is the object returned by `client.beta().agents().create(...)`, and `environment` is an existing environment. The Java SDK also accepts the shorter `.agent(agent.id())`, which passes only the ID.